**We verified `example.com`, yet staff on `eu.example.com` and a few members on Gmail have no account events in the Compliance API Activity Feed. How do we cover them?**

Account-level activities, such as `account_deleted` or `trusted_device_revoked`, are recorded only for email domains that the parent organization has verified. Subdomains count separately, so `eu.example.com` needs its own verification. Recording begins at that moment, and earlier activity is not backfilled.

The Gmail members cannot be covered: the feed does not record these activities for domains you cannot verify, such as `gmail.com`.

Check one thing before verifying. If the parent organization requires SSO, the newly verified domain requires it too, for the same products.